**Narrowed validation in the Anthropic Terraform provider's REVIEW.md**

REVIEW.md of the Anthropic Terraform provider treats narrowed validation as a breaking change that invalidates existing configurations. Its examples are a value dropped from an enum, matching made case-sensitive, a new length, range, pattern or cross-attribute rule, and the provider's `ValidateConfig` or `ModifyPlan` code rejecting a value. The same class includes making an attribute sensitive, because outputs that expose the attribute then fail. The file calls that last case mild and still tells the reviewer to say so.